**I've been trimming my MCP tool descriptions to 2,048 characters because Claude Code cuts them off there. Is that still needed?**

For descriptions that the model loads through tool search, that figure is out of date. Claude Code 2.1.295, released October 8, 2026, moved the cutoff for those from 2,048 characters to 16,384. A limit remains, so text past 16,384 characters is still cut. Don't confuse this with descriptions sent up front in the prompt. Those have a separate default limit, shared with MCP server instructions, which Claude Code 2.1.296 (October 9, 2026) raised from 2,048 to 4,096 characters.